**Our Macs get server-managed settings from claude.ai, so is the managed-settings.json we left on them dead weight for Claude Code?**

Not entirely. With `managedSourcesBehavior` at its default, `"first-wins"`, Claude Code selects one managed source by rank and reads most keys from that source alone. The exception is a specific group of cross-source keys, which a lower-ranked admin source can still set. Examples are the sandbox locks, `forceRemoteSettingsRefresh`, and the per-variable `env` merge (v2.1.223 or later).

Admin sources are the top three in the ranking: remote settings, MDM or OS-level policies (the macOS plist or the HKLM registry key), and managed settings files. The HKCU registry on Windows is user-writable and isn't counted as one. Run `/status` to see which source Claude Code used and which it skipped.